**Does updating one project tag wipe the others? And what if one value in my request gets rejected?**

*I'm used to APIs where an update replaces the whole map, so I've been reading and resending everything.*

There's no need to resend. In the Admin API for Claude Enterprise project tags (beta), an update changes only the tags it names. This Python SDK call sets `cost_code` and leaves a claude.ai project's `team` tag as it was:

```python
import anthropic

client = anthropic.Anthropic()

client.beta.organization.apps.projects.tags.update(
    "claude_proj_01KGp4eZNug9ri4kE35RSppq",
    tags={"cost_code": "CC-2075"},
)
```

An update is also all-or-nothing. If you name several tags and the API refuses any one of them, it changes nothing, so the acceptable tags in that request aren't applied either.